**We're nowhere near our Claude Tag budget, yet Claude is getting throttled in Slack. Shouldn't a higher cap mean more speed?**

Those are two separate controls. The spend limit caps how much your organization is charged each month, and it doesn't change how fast Claude can work.

Claude Tag also applies its own throughput limits on how quickly threads can be started and messages delivered. An organization with many busy channels can hit one of these while the spend limit still has plenty of room. Raising the spend limit doesn't clear a rate limit. When one is hit, Claude says so in the thread and names a short wait, after which you re-send the message.